The Enterprise Frontier Safeguards (EFS) program is meant for established organizations, specifically ones that Anthropic can verify from public records. For applications from Claude Platform, Claude Platform on AWS, or Claude Models on Google Cloud (Anthropic managed), review can take several weeks. EFS is in beta. It is available under the company's agreement with Anthropic, such as the Internal use only terms, the Commercial Terms of Service, and the Service Specific Terms.